**Questions and answers: review and provenance in Bluesky Posts Skills**

*Is Bluesky Posts Skills an official Bluesky product?*
No. Automations.app developed these writing skills independently for use with Bluesky. Bluesky is not affiliated with them, does not sponsor them and has not endorsed them.

*What does the Verified label on its Claude marketplace listing mean?*
Verified is a developer tier, given to plugins from developers whose identity Anthropic has verified. The maker in this case is Automations.app.

*Where is the plugin categorized?*
It appears under Marketing and under Websites.

*Which skill checks the content of a draft?*
That is `bluesky-disclosure-and-claims-review`. Before a human publishes, it reviews organic post drafts for commercial relationships, for claims backed by evidence, for privacy and for editorial transparency.

*Which skill looks at the audience for a conversation?*
`bluesky-conversation-boundary-review` does. It reviews the audience boundaries proposed for replies, threads and quote posts, and it draws a line between controls that are currently observed and preferences.

*How do those two reviews relate?*
Their timing is the same, since each is described as taking place before a human publishes. Their subjects differ: the disclosure-and-claims skill examines what an organic draft discloses and asserts, while the conversation-boundary skill examines the proposed audience limits around replies, threads and quote posts.